A hotel group has bought a smaller chain that set up its own company login for Claude a year ago. Viktor, the group's IT lead, wants the chain's organization under the group's setup, but he can't invite it.

In Claude, an organization invited through Merge Organizations can't already belong to another parent organization, the entity that stores single sign-on (SSO) settings and verified domains. The chain's organization sits under its own parent, so it has to be detached first, which Viktor requests by contacting support. Detaching clears that organization's existing domain verification and SSO/SCIM configuration (SCIM being one of the user provisioning methods). He should therefore confirm that the chain's admins are aware before he makes the request. The other merge requirements still apply afterward, including that every member's email address matches the group's verified domains.